**No CA key on the host, yet secrets remain**

Using your own server certificate keeps the certificate authority (CA) key out of a Claude Enterprise MCP tunnel's Docker Compose deployment. The TLS key and the connect token are on the host all the same, and under the other two certificate options the CA key joins them. Count Docker access as equal to root access, and apply file permissions and encryption at rest to the place where these secrets live. That place is the `data/` directory.